**Overriding `close()` on a computer toolset driver**

`close()` is the shutdown method of `BetaAbstractComputerToolset20260801`, the beta class for Claude's computer use tool in Anthropic's Python and TypeScript SDKs. A driver (your subclass that operates the desktop) overrides it to release its own display connection. The order matters: the base class's `close()` runs first, so that no tool call is still using the desktop, and the display is closed afterward. In TypeScript, with `this.display` as your wrapper around the desktop:

```typescript
override async close(): Promise<void> {
  await super.close();
  await this.display.close();
}
```